**Q: My shopping agent finally has a working flow, but I have no way to tell whether a change makes it better or worse. Does the commerce-builder plugin help with that?**

Yes. The commerce-builder plugin for Claude Code, in the GitHub repository anthropics/commerce-agents, has a command for that situation: `/author-commerce-evals`. It is meant for a shopping or merchant agent that has a working flow and no measurements. It builds an eval suite in three parts: a runner, the first ten cases written against your own catalog, and a replay gate for CI. The command sets the order of work. The details it applies, namely the shape of a case, the kinds of scorers and the run pattern, come from the commerce-evals skill.